**Does each new hire need their own block list?**

Tomasz is the Primary Owner of a Claude Enterprise organization at a logistics company. Last month he picked several Microsoft Purview sensitivity labels that Claude's Microsoft 365 connector should refuse. Now forty warehouse planners are joining, and he wonders whether he has to repeat the choice for each one.

He doesn't. Sensitivity label blocking, which is available on Enterprise plans with some exceptions, is tied to the Microsoft Entra tenant, meaning the company's organization in Microsoft Entra. An Owner or Primary Owner connects that tenant and chooses the labels under **Organization settings > Data and privacy**. The blocking then applies to everyone who connects with a work or school account from that tenant, so planners who connect with their company accounts are covered.

One exception holds for all of them: if Microsoft reports no label for a labeled file, Claude can still read it.